**Is there a Claude API call that breaks our organization's activity down by individual user for a single day?**

Yes. The organization analytics part of the Claude API has an endpoint named List User Activity, which returns per-user activity for a given day. You call it with a GET request:

```
GET /v1/organizations/analytics/users
```

Results from List User Activity use cursor-based pagination. In that style of paging, the results are split across pages, and a cursor, a marker of your position in the list, is what you use to move from one page to the next. A script that collects one day's activity for every user should therefore be written to follow the cursor through the pages.